**Our script sends `anthropic-beta: ce-plugins-2026-09-01` when it downloads plugin archives, and a colleague insists that the call fails without it. Is that header mandatory?**

It isn't. The Download Plugin Version Archive endpoint of the Plugins API (available to Claude Enterprise organizations) accepts `anthropic-beta: ce-plugins-2026-09-01` but does not require it, so your script can keep sending it or drop it. If you drop it, the request must send the `anthropic-version` header instead. This request has no beta header:

```bash
curl https://api.anthropic.com/v1/organizations/plugins/$PLUGIN_ID/versions/$VERSION/content \
    -H 'anthropic-version: 2026-10-21' \
    -H "Authorization: Bearer $ANTHROPIC_API_KEY"
```